Telling a prospect who will contact them next, and by when, takes information that comes from the financial advisor. Anthropic's Claude for Financial Advisors plugin therefore directs Claude to get the real contact and timeline from the advisor first, and to hold off finalizing until it has asked. Made-up names, made-up turnaround times and promises of a particular outcome are all ruled out. This rule belongs to the plugin's prospect-intake skill and governs the part of the What-to-Expect Memo headed "Who You'll Hear From, and When."